# Questions and Answers: Authenticating a List Files Call on Different Platforms

**What does List Files do?**
It is the Claude API method at `GET /v1/files`. The reply holds `data`, an array of FileMetadata objects describing files, and `next_page`, a cursor for the next set of results.

**Which credential does the request to `api.anthropic.com` use?**
An API key, sent as a bearer token:

```bash
curl https://api.anthropic.com/v1/files \
    -H 'anthropic-version: 2026-10-21' \
    -H "Authorization: Bearer $ANTHROPIC_API_KEY"
```

**Does Microsoft Foundry take the key in the same header?**
The Foundry request uses an `api-key` header instead. Its URL also differs: it starts with the Foundry resource name and puts `/anthropic` ahead of `/v1/files`.

```bash
curl https://$ANTHROPIC_FOUNDRY_RESOURCE.services.ai.azure.com/anthropic/v1/files \
    -H 'anthropic-version: 2026-10-21' \
    -H "api-key: $ANTHROPIC_FOUNDRY_API_KEY"
```

**Where does the token come from on Google Cloud (Anthropic managed)?**
The command `gcloud auth application-default print-access-token` prints it, and the request sends it in `Authorization: Bearer`. The host is `claude.googleapis.com`, and the path names the project, the location `global` and the workspace before ending in `/invoke/v1/files`.

```bash
curl https://claude.googleapis.com/v1/projects/$ANTHROPIC_GOOGLE_CLOUD_PROJECT/locations/global/workspaces/$ANTHROPIC_GOOGLE_CLOUD_WORKSPACE_ID/invoke/v1/files \
    -H 'anthropic-version: 2026-10-21' \
    -H "Authorization: Bearer $(gcloud auth application-default print-access-token)"
```

**What stays the same across these three requests?**
Each URL ends in `/v1/files`, and each request sends `anthropic-version: 2026-10-21`. That header is one of the two optional headers of List Files, and `anthropic-workspace-id` is the other.